# Troubleshooting: a session is missing from the Compliance API

**Symptom.** A user in your Claude Enterprise organization ran a session (a single conversation with Claude), but neither `/v1/compliance/apps/sessions/local` nor `/v1/compliance/apps/sessions/remote` lists it.

**Check capture conditions first.** Local sessions, which run on users' machines, are captured when the Compliance API is enabled for the organization and while users are signed in with their Claude Enterprise account.

**Check how Claude Code was authenticated.** The session endpoints leave out Claude Code sessions that used a Claude Console Developer API key. They also leave out those run through a third-party cloud platform such as Amazon Bedrock, Claude Models on Google Cloud (Google managed), or Microsoft Foundry.

**Check whether it was a Claude Code cloud session.** These run on cloud infrastructure instead of the user's machine, and the category includes Claude Code cloud scheduled tasks. Running in the cloud does not make them remote sessions, so they are not returned unless they belong to a project in the new projects experience (beta coverage). The remote endpoints draw only on Cowork, Claude Tag, Claude Duet, and the new projects experience.

**Check for zero data retention (ZDR).** When ZDR is in effect for a local session, list results exclude it. A 404 from the retrieve or messages endpoint is the expected response for such a session.

**Check for HIPAA readiness.** With that enabled, the local endpoints return Cowork and Claude Code sessions and nothing from other products. Captured session content in those organizations is stored for 30 days, so the age of the session also matters.